**Q: I'm new to Anthropic's APIs and was browsing the Compliance API list. There's something called "Download artifact content." What is it actually meant for?**

A: Its job is retrieval for compliance work. Download artifact content is an endpoint in the Claude API's Compliance API that lets you download what one version of an artifact contains, for compliance purposes. You call it with `GET /v1/compliance/apps/artifacts/{artifact_version_id}/content`, where `artifact_version_id` names the version you want, and you get back that version's full text content. So when a compliance task requires the actual contents of a particular artifact version and you have that version's ID, this endpoint is the one to call.